**The botify-tables-sql skill**

`botify-tables-sql` is a skill in the Botify plugin for Claude that queries Botify's data warehouse. The warehouse data it covers is crawl, logs, Search Console and AI visibility data. Queries are written in BigQuery Standard SQL and go through the `tables_*` tools of Botify MCP, the connection between AI assistants and Botify. The skill then puts the results to use for SEO (search engine optimization) and GEO (Generative Engine Optimization).